**I'm going through Claude Academy's Claude Enterprise deployment course and my notes are all over the place. Is there a template for the rollout plan?**

Yes, the course offers a download called the work-along companion. It is a rollout plan that you fill in lesson by lesson, and it comes in two formats: an editable Word document and a fillable PDF. Both contain the same plan, so choose the format you prefer to work in.

The companion also holds the output of the intake questionnaire, the widget that flags which rollout decisions need extra attention at your company. After completing the questionnaire, copy the result into the companion and record it under Lesson 2.